**Q: I edited one of our plugin's skills. Do I push the new version through the Claude Tag Bundle plugins endpoints?**

No. Uploading a plugin or changing what's inside it is the job of the Plugins API. The Bundle plugins endpoints of the Claude Tag API (beta, Claude Enterprise only) control which plugins a Bundle loads, a Bundle being the object that gives Claude tools in Slack. Reach for those endpoints in three situations: you want the list of plugins that Claude loads in Slack kept under version control, you want a pipeline to hand a plugin to a team, or you need a plugin to stop loading in Slack.